The "other inputs" of the claude-for-manufacturing consolidated dataset are the entity tabs beyond its five anchors (part, production work order, sales order, lot, asset). They are `inventory` (one row per part per location), `purchase_orders` (one per PO line, joined on part and supplier ID), `production_output`, `downtime_events` (one per stoppage, joined on asset, with start, end and reason code), `inspection_results` (one per measurement vs spec, joined on lot or production work order), `maintenance_work_orders` (one per maintenance ticket, joined on asset), `plan` (one per part per date) and `ncrs` (one per NCR). Supplier is a join key on `purchase_orders`, not an anchor.